The board-minutes skill belongs to the corporate-legal plugin in Anthropic's claude-for-legal GitHub repository. It drafts minutes for board or committee meetings in the user's house format, which it learns from seed minutes, the sample minutes that serve as its template. The skill auto-detects upcoming board and committee meetings from the user's calendar, then asks for the agenda and any slides or pre-read materials before producing a complete draft. Written consents in lieu of meetings are also within its scope.